Auto-disable of a Claude Managed Agents (beta) webhook endpoint happens in three cases: a `3xx` redirect response, a URL that resolves to a non-public IP address, and sustained delivery failures. Each is reversible. Resolve the issue, then re-enable the endpoint in the Claude Console, unless you have replaced it with a new endpoint. Events emitted during the disabled period are not replayed.